**A second Entra application for a group with less read access**

A second application registration is how the Claude for Government Microsoft 365 connector gives one group less read access.

1. Register it in Microsoft Entra and approve only the permissions the group should have.
2. On the group's card, enter its **Client ID**, select only those permissions under **Access**, and save.
3. Look up group members to confirm they get the group's card. Check anyone who is also in another group, because a higher-priority group's settings would apply instead.
4. Have members restart Claude Desktop and select **Connect** again.